**Which S3 locations a Bedrock agent session can use**

Only general purpose buckets, addressed by bucket name, work for S3 resources in Claude Managed Agents on Amazon Bedrock (beta API). An access point alias should not be used, whether the resource is a mounted folder (`s3_mount`) or a copied file (`s3_object`). A mount must name at least one folder after the bucket, as in `s3://bucket/folder/`, and the address may reach 1024 characters once any `{session_id}` placeholder has become the real session ID. This address is the `s3_uri` field.